**Q: There's an approved antibody among the Binder Gauntlet PD-L1 controls, so I assume the screen picks up approved anti-PD-L1 antibodies in general?**

No, that assumption goes too far. The PD-L1 reference panel of the binder-gauntlet skill in anthropics/life-sciences contains one antibody-derived control, in the role of a positive that the screen is known to see. It is the Fv (the paired variable domains) of an approved anti-PD-L1 antibody, built as a single chain in the order VH–linker–VL from the heavy and light chains of PDB entry 5GRJ. That single chain is a construction, and §1 of the skill's `backtests.md` explains how and why. The same part of `backtests.md` also says which approved antibodies the screen does *not* see.